**Q: My Claude Managed Agents session went idle with `budget_reached`. I figured that means it's dead and I have to start a new one. Is that so?**

The session is not dead. A `session.status_idle` event whose `stop_reason` is `budget_reached` should break your client's event loop, as any `stop_reason` other than `requires_action` does, but it is not terminal. The session can resume.

Only a change to the budget or removal of the budget resumes it, so sending another message is not the way forward. If you want the run to continue, edit the budget or remove it. When you set a new amount, remember that a Managed Agents budget is expressed in cents: "500" is $5.